**Q: Should my raw-HTTP Claude API client treat `content_block_start` as the first chunk of the answer? I was going to print `content_block.text` from it and then carry on with the deltas.**

Nothing would print, since a text block opens empty. In the Server-Sent Events stream, `content_block_start` announces a new block and its type, while the words follow in `content_block_delta` events:

```
event: content_block_start
data: {"type":"content_block_start","index":0,"content_block":{"type":"text","text":""}}

event: content_block_delta
data: {"type":"content_block_delta","index":0,"delta":{"type":"text_delta","text":"Hello"}}
```

Use the start event to learn that the block's `type` is `text`. Then take the output from `delta.text` of each delta whose `type` is `text_delta`; in this stream that yields `Hello`.